On a documentation tool for a robotics kit, the agent needs the project's files on hand and also needs GitHub's MCP server, which supplies GitHub tools. The developer expects a single field for "GitHub access" and cannot find one.

Claude Managed Agents uses two places. The token for the mounted repository goes in the `authorization_token` field of the `github_repository` resource. The credential for the GitHub MCP server is held in a vault, a container for credentials, which the session attaches through `vault_ids`. One Ruby SDK call under `client.beta` shows both:

```ruby
session = client.beta.sessions.create(
  agent: agent.id,
  environment_id: environment.id,
  async_tools: {type: "enabled"},
  vault_ids: [vault.id],
  resources: [
    {
      type: "github_repository",
      url: "https://github.com/org/repo",
      mount_path: "/workspace/repo",
      authorization_token: "ghp_your_github_token"
    }
  ]
)
```

The agent itself declares the MCP server in `mcp_servers` without any auth, because that auth belongs in the vault.